Enterprise Frontier Safeguards (EFS) is an offering that Anthropic developed for its business customers. Anthropic describes it as providing state-of-the-art detection of sophisticated misuse while staying compatible with zero data retention, abbreviated ZDR. In the context of EFS, zero data retention means that an enterprise's data is retained by neither Anthropic nor any cloud provider.